Diagnosing a failed rejoin in Zoom Contact Center means looking in three places. The URL and deep link configuration on the platform comes first, the rejoin settings on the admin side come second, and the wiring of the rejoin handler comes last. This sequence is the list of checks under "Rejoin Flow Fails" in "Common Drift and Breaks", the Contact Center troubleshooting guide that ships with the Zoom plugin for Claude.